Owen's code-review service uses the Claude Agent SDK and splits a large repository among several subagents, the helper agents that take on a subtask and return only their final response. His dashboard cannot tell how many helpers are still busy, and he has no tidy place to gather their findings into one report.

Two hooks cover this. Hooks are callbacks that fire at specific points in the Agent SDK's agent loop. `SubagentStart` fires when a subagent spawns, and `SubagentStop` fires when a subagent completes. The pair is commonly used to track and aggregate the results of parallel tasks. Owen can count a helper as active in the `SubagentStart` callback, then mark it finished and fold its outcome into the combined report in the `SubagentStop` callback. The Python and TypeScript SDKs both support the two events.